**Q: I'd like to upgrade our browser agent from Claude Sonnet 5.5 to Claude Sonnet 5.6. We call it through Amazon Bedrock with the Python SDK. Anything to watch for?**

Amazon Bedrock doesn't list Claude Sonnet 5.6 for the browser and computer use SDK toolsets, the beta Python and TypeScript classes that let Claude control a browser or desktop. On AWS, the route that lists it is Claude Platform on AWS, through the Messages API. Two other models follow the same pattern: Claude Opus 5.6 and Claude Fable 5.2 are supported on Claude Platform on AWS but not listed for Bedrock. You can stay on Bedrock with Claude Sonnet 5.5, which both AWS routes list, or move to Claude Platform on AWS for Claude Sonnet 5.6.